**Cheat sheet wanted: for the session resource methods in Claude Managed Agents, what goes in the first argument slot? I keep mixing them up in Java.**

Two of the three beta methods lead with the session ID, and one doesn't:

```java
client.beta().sessions().resources().add(session.id(), addParams); // a built ResourceAddParams
client.beta().sessions().resources().list(session.id());
client.beta().sessions().resources().delete(resource.id(), ResourceDeleteParams.builder()
    .sessionId(session.id())
    .build());
```

With `add` and `list`, the Anthropic Java SDK expects `session.id()` up front. The exception is `delete`: its first argument is the ID of the resource being detached, the `sesrsc_...` value that `add` returns, and the session ID moves into `ResourceDeleteParams` by way of `.sessionId(...)`.